What matches a green sofa? Which colors suit navy blue at a wedding? What color should the walls or the front door be painted? Questions of this kind, about colors that go together or the right color for an object, are the stated use for one part of Pagespool's Color Palette Generator plugin for Claude. That part is the component named `color-palette-generator`.